**Leaving a seat-based Enterprise plan at or before renewal**

Organizations with legacy Standard and Premium seats in Claude Enterprise change plans when their contract next renews. Those that don't want to wait can ask for an earlier migration through their Anthropic Contact or the Sales team. One preparation matters in either case: organization, group, and individual spend limits need a review, since they will count all usage and a low one can quickly block users. The plan that these organizations end up on is the usage-based single Enterprise seat model.